# Bug report: agent answers only the first tool call

**Environment:** Claude API, Anthropic Python SDK, `claude-opus-5-6`, with the server tool `web_fetch` (API-executed) and the client tool `run_command` (executed by us).

**Symptom.** The continuation request fails when one response contains a fetch and two commands. The message starts with "`tool_use` ids were found without `tool_result` blocks immediately after:" and states that each `tool_use` block must have a corresponding `tool_result` block in the next message.

**Faulty code** (`execute` is our helper that returns a tool's output):

```python
calls = [b for b in response.content if b.type == "tool_use"]
tool_results = [
    {"type": "tool_result", "tool_use_id": calls[0].id, "content": execute(calls[0])}
]
```

**Cause.** Only some of the client IDs were answered. This is one of three follow-up mistakes that produce the client tool error, and the failure comes earlier than any complaint about the server tool. The other two are placing content ahead of the results and sending no `tool_result` blocks.

**Fix:**

```python
tool_results = [
    {"type": "tool_result", "tool_use_id": block.id, "content": execute(block)}
    for block in response.content
    if block.type == "tool_use"
]
```

**Reviewer question: should the fetch get an entry too?** No. Our code writes results for `tool_use` blocks only. The `server_tool_use` block appears without a result because its call is unfinished, and the result will arrive in a later response. To move the turn forward we send a user message made of the client `tool_result` blocks alone, with the same `tools` array as the first request.